How can a second Claude API key be tried with the `ant` command-line tool just once, while the usual key stays in `ANTHROPIC_API_KEY`? Pipe the other key to the command and tell `ant` to take its key from standard input. The replacement lasts for a single run, and the flag that enables it is `--api-key-stdin`.